**The `zoomapp:inmeeting` scope**

`zoomapp:inmeeting` is the minimum required scope for a Zoom App, according to the Zoom Apps SDK Debugging Guide in the Zoom plugin for Claude. A developer sets it in Zoom Marketplace (marketplace.zoom.us) by opening the app and going to the Scopes tab. The guide lists it as part of the Marketplace configuration for local development, after the settings on the Feature tab.